Noor is testing an approval step for a farm-planning agent and wants proof that her own code gets consulted before a temperature lookup. She is unsure which tool name her function will receive.

In the TypeScript Claude Agent SDK (v0.3.301 or later, since `permission_policy` is TypeScript-only), she marks the tool `always_ask` and supplies a `canUseTool` callback. `weatherServer` is the object returned by `createSdkMcpServer()`:

```typescript
options: {
  mcpServers: {
    weather: {
      ...weatherServer,
      tools: [{ name: "get_temperature", permission_policy: "always_ask" as const }]
    }
  },
  allowedTools: ["mcp__weather__get_temperature"],
  permissionMode: "default",
  canUseTool: async (toolName, input) => {
    console.log(`Approval requested for ${toolName}`);
    return { behavior: "allow", updatedInput: input };
  }
}
```

Although the tool is in `allowedTools`, the policy stops that list from approving it, and the callback is invoked. It receives the fully qualified name, so a temperature query prints `Approval requested for mcp__weather__get_temperature`. Returning `behavior: "allow"` approves the call, and Claude's answer follows.